**Separate organization for features refused under HIPAA readiness**

A separate organization is where a workload belongs when two things are true: it doesn't require HIPAA readiness, and it needs features that the Claude API refuses for HIPAA-configured organizations, such as `code_execution`. HIPAA readiness is enforced across a whole organization, so a HIPAA-enabled organization gets a `400` `invalid_request_error` for such features even on requests from workloads that have no HIPAA requirement.